**Q:** Can I just run `ant apply` once at `managed-agents/self-hosted-sandboxes/` in claude-quickstarts and be done?

**A:** Don't. The runbook for these Managed Agents demos says never to run `ant apply` from that top-level directory, for two reasons. First, the command walks into the poller demos (`docker/`, `docker-memory/`, `archil/` and `openshell/`) and creates their resources too. Second, it leaves a `claude-lock.json`, the file that records resource IDs, in the top-level directory, and every directory below then finds that file first. Run `ant apply --yes .` from the directory of the demo you want instead, or from `webhook-demo/` for the five webhook-started providers.